An older Claude model can remain reachable through another cloud platform, which is why the Claude API's tool use pricing table still gives system prompt token counts for several of them. The platforms differ by model. Amazon Bedrock (bedrock-runtime) is the exception for Claude Sonnet 4.5, while Claude Models on Google Cloud (Google managed) is the exception for Claude Sonnet 4. The table labels models in this state as retired, a label meaning that they may still be available on other cloud platforms.